**Q: I've been hunting for a per-channel toggle so Claude stays out of two of our Slack channels. We're a Team plan org and all I see is Respond in channels. Where's the channel one hiding?**

It isn't hiding. When a Team plan organization has the single **Respond in channels** switch in Claude Tag settings, that switch works on the channels of all connected Slack workspaces at once and offers no setting for an individual channel.

To keep Claude out of particular channels, leave **Respond in channels** on and add blocked channel patterns for those two channels. Turning the switch off would be too broad, since Claude would then stop answering in every channel rather than only the two you have in mind.